# Shift Handoff: Four Preserved Thinking Alerts

Our research agent calls a Claude API model with preserved thinking. The API verifies each replayed `thinking` block against the earlier conversation and names failures in a diagnosis header by `pattern` and `kind`. We compare request pairs with the script `prefix_diff.py`.

**Alert 1, open.** Pattern `unknown`, kind `blocks_replaced`. That label means either a history shortening that the API doesn't name more precisely or several edits in one request, and it can also arrive with kind `blocks_removed`. The attribution line read `replaced by 1 message(s)`, which points at our summarizer. The usual compaction fixes apply; I propose simple compaction, meaning a summary plus the new turn with nothing older replayed.

**Alert 2, fix in review.** Kind `predecessor_missing`. Our error handler removes thinking blocks, retries, and never writes down what it removed. Unrecorded strip-and-retry is a known source of `predecessor_missing` and `predecessor_reordered`. The patch makes the strip deterministic and saves it with the conversation so that it replays the same way each time.

**Alert 3, cause found.** Pattern `image_url_resigned`, kind `media_content_changed`. We first blamed URL re-signing, but rotation alone is fine, since the check compares bytes and a new URL to the same file passes. Someone had re-uploaded the chart, so the bytes differed from the first fetch.

**Alert 4, escalated.** A thinking block was dropped with no pattern at all. The diff shows no change between the two requests, and their digests match. A drop or 400 under those conditions is not a harness bug, so I reported the request id to Anthropic and changed no code.